**A tagging script that fails from a different machine**

The same project tags call to the Claude Admin API (beta) can succeed on one machine and be forbidden on another when your organization has an IP allowlist and the second machine's address falls outside it. Changing the tags won't help; run the request from an address that the allowlist permits. The `403` response identifies this cause with `ip_not_in_allowed_range` in `error.details.error_code`.